**Q: We have a Business Associate Agreement with Anthropic, so I assume patient data is fine in a workspace running Enterprise Frontier Safeguards. Correct?**

No. Your Business Associate Agreement (BAA) doesn't cover Enterprise Frontier Safeguards (EFS), and EFS, which is in beta, isn't a HIPAA-eligible service. Protected health information (PHI) must not be sent to any workspace that uses EFS.

On Claude Platform on AWS, put PHI workloads in a separate organization that has HIPAA readiness turned on. The separation is at the organization level, not just the workspace level: an organization with HIPAA readiness on can't get EFS, so the two kinds of workload live in different organizations.